**An open notification stream in stateless MCP**

A stream of server notifications that stays open can look like connection-level state, yet the Model Context Protocol (MCP, 2026-07-28) models it differently. The stream is simply the response to a request, so the exchange still counts as request/response. Any state involved belongs to that request, and the underlying connection does not own it. MCP refers to requests that behave this way as long-lived requests, and `subscriptions/listen` is one of them.